Evaluating a vendor's proposal against internal criteria takes only one tool category in the Agent SDK workshop (anthropics/agent-sdk-workshop). That category is `knowledge`, which the workshop's tool library already includes, so nothing new has to be added. The `verifier` and `classifier` sub-agents complete the suggested setup. The workshop lists this proposal-evaluation agent under the name Vendor review.